Archiving or deleting a vault or vault credential from a `limited` cloud sandbox in Claude Managed Agents (beta) is a bad way to begin a replacement. Once that call is made, the credential can't be used again, and for a vault this is true of each credential inside it. The follow-up call that creates the replacement can then fail with any key. Run both the removal and the creation from your own machine, CI or servers.